Each developer on Aisha's team keeps a small script that takes Claude Code's event data and forwards it to a shared logging service. The copies have drifted apart, and she would like the logic to live on the server.

Claude Code's HTTP hooks do the forwarding themselves. A hook with `type: "http"` and a `url` POSTs the event data to an HTTP endpoint instead of running a shell command. The endpoint receives the same JSON that a command hook would get on stdin, and it returns results in the HTTP response body using the same JSON output format as command hooks.

This type suits cases where a web server, cloud function or external service should handle the hook logic, such as a team's shared audit service. Aisha can move the scripts' logic into her service and point each hook at its address.